Rosa manages the on-call rotation for a team that keeps a payments service running. A colleague sent her Anthropic's On-Call Kit (GitHub repository anthropics/oncall-kit), which puts Claude in an incident channel to investigate alerts and post a first-pass diagnosis. Skimming it, she saw build failures and merge queues everywhere and wondered whether it was useless to anyone outside build engineering.

It is not. The kit's README explains that it is written for a CI (continuous integration) and build-infrastructure on-call only because that is the worked example, and that "nothing binds it there." Rosa's team can adapt it to payments work by replacing the failure-class files in `skills/triage/references/` with their own and letting the setup skill mine their incident history for the classes they actually face.